`WithAPIKey`, from the Anthropic Go SDK's `option` package, hands an explicit API key to `anthropic.NewClient`. Its intended use is narrow: cases where a specific key must be injected into the client. Ordinary setups for Claude Managed Agents, and local development especially, should call `anthropic.NewClient()` with no arguments so that credentials resolve from the environment.

```go
import (
    "github.com/anthropics/anthropic-sdk-go/v2"
    "github.com/anthropics/anthropic-sdk-go/v2/option"
)

client := anthropic.NewClient(
    option.WithAPIKey("your-api-key"),
)
```